Supermetrics' Claude connector includes write actions, meaning that it can change campaigns as well as read their data. By having a conversation with Claude, marketers can create and edit campaigns on Google Ads, Meta, Microsoft Advertising, TikTok, LinkedIn and Snapchat. Human approval is required before anything goes live. Anthropic's case study on Supermetrics contrasts this with most data platforms, which stop at reading campaign data.